A backend developer at a large retailer exports per-employee usage of connected tools in Claude, and her file always stops at exactly 100 rows although far more people are active.

She is reading only the first page from the Claude API's beta Get Connector Usage endpoint. `limit` sets results per page, from 1 to 1000, and defaults to 100. To continue, she copies the response's `next_page` value into the `page` parameter:

```
GET /v1/organizations/analytics/connectors?date=2026-06-08&group_by[]=user_id&limit=1000
GET /v1/organizations/analytics/connectors?date=2026-06-08&group_by[]=user_id&limit=1000&page={next_page}
```

The `page` value is an opaque cursor, not a page number, so she passes it along unchanged from the previous response. Grouped and ungrouped responses paginate the same way. The endpoint is available on a Claude Enterprise plan with an API key that has the `read:analytics` scope.